**How long does a polling MCP client have between polls before the server tears down its subscription, and can I change it?**

You can change it. Poll subscriptions in SEP-3415 (MCP Events Extension, created 2026-10-05) are leased: each `events/poll` renews the lease, and the `on_unsubscribe` teardown hook fires when it expires without renewal. The non-normative SDK guidance makes the lease window configurable, as in the example Python server SDK:

```python
server = MCPServer(
    poll_subscription_ttl=timedelta(minutes=5),
)
```

Five minutes is the value used in this example. For the default, the window SHOULD be a small multiple of the server's typical `nextPollMs`, its poll interval value, so that a well-behaved client never lapses between one poll and the next.